**I sent `model` as a string when creating my Bedrock agent, so I expected a string back. My parser choked. What shape is it?**

Expect an object. In the example for Create Agent in Managed Agents on Amazon Bedrock (beta), the request sends `"model": "us.anthropic.claude-sonnet-5-5"` as a plain string, and the response returns `model` with four fields:

```json
"model": {
  "id": "us.anthropic.claude-sonnet-5-5",
  "effort": {"type": "low"},
  "inference_geo": "inference_geo",
  "speed": "standard"
}
```

Read the inference profile ID from `model.id`. The `effort` field, which sets how hard Claude works on each inference call, is itself an object here, and `{"type": "low"}` and `"standard"` are example values. On the request side, `POST /anthropic/v1/agents` accepts the inference profile ID either as a string or as `id` in an object.